Did the agent actually do what the skill told it to? Hana, a QA analyst, asks this after her version loses a comparison, since a poor result might come from steps that were skipped along the way.

The skill-creator plugin from anthropics/claude-plugins-official records this in `analysis.json`, the file written by its post-hoc analyzer. The `instruction_following` object has a `winner` entry and a `loser` entry, and each holds a numeric `score` and a list of `issues`. The schema's sample shows the shape:

```json
"instruction_following": {
  "winner": {
    "score": 9,
    "issues": ["Minor: skipped optional logging step"]
  },
  "loser": {
    "score": 6,
    "issues": [
      "Did not use the skill's formatting template",
      "Invented own approach instead of following step 3"
    ]
  }
}
```

Even the winner has an issue in this sample. Hana checks the `loser` entry of her own file for departures from the skill's steps.